**How does my hook say "no" to a tool call?**

*I guessed that returning `False` from my hook would stop the call. What is a `PreToolUse` hook in the Claude Agent SDK for Python supposed to return?*

It returns a dict in both cases. To block the call, return a `hookSpecificOutput` object that names the event, sets `permissionDecision` to `"deny"` and gives a `permissionDecisionReason`. When the hook has no reason to block, return an empty dict, `{}`.

```python
async def check_bash_command(input_data, tool_use_id, context):
    if "foo.sh" in input_data["tool_input"].get("command", ""):
        return {
            "hookSpecificOutput": {
                "hookEventName": "PreToolUse",
                "permissionDecision": "deny",
                "permissionDecisionReason": "Command contains invalid pattern: foo.sh",
            }
        }
    return {}
```

Register the function for Bash with `HookMatcher(matcher="Bash", hooks=[check_bash_command])`.